A developer who wants to try functionality that the standard API does not yet include has a defined route on Claude Platform. The route serves experimental features as well as new model capabilities. Agent configurations in Claude Managed Agents are reached this way while they are in beta, with `managed-agents-2026-04-01` as the required value. Values of this kind are called beta headers.